An empty `properties` object, `"properties": {}`, in the `requestedSchema` of a Model Context Protocol (MCP) form mode elicitation request turns it into an approval-only prompt. Under the 2026-07-28 specification, the server asks the user for no data fields, and the accepted response then carries `"content": {}`. The request and the accepted result look like this:

```json
{
  "method": "elicitation/create",
  "params": {
    "mode": "form",
    "message": "Do you approve this action?",
    "requestedSchema": { "type": "object", "properties": {} }
  }
}
```

```json
{ "action": "accept", "content": {} }
```